A freelance consultant is setting up messaging for a subscription coffee roaster. The client advertises on Meta, takes payments through Stripe and has an older email design in its account. She needs to know whether these can be hooked up from her AI client.

Pushwoosh ManyMoney, a Claude marketplace plugin that connects an AI client to a Pushwoosh project, includes four connection tools that fit her list:

- `connect_legacy_email_template`
- `connect_meta_ad_accounts`
- `connect_meta_integration`
- `connect_stripe_integration`

Meta gets two tools, one for the integration and one for ad accounts. Stripe has `connect_stripe_integration`, and `connect_legacy_email_template` is the tool named for legacy email templates. The plugin's listing names Stripe and Meta among the integrations it manages, alongside Segment and Shopify.